After a year with Claude Code in the terminal, Mei opens the Code tab in Claude Desktop and presses Shift+Tab to change the permission mode. The mode stays as it was.

That habit doesn't transfer. `Shift+Tab` cycles permission modes in the terminal's interactive mode, but it doesn't do so in Desktop. The Code tab uses menus, each with its own macOS shortcut:

- **Cmd+Shift+M** opens the permission mode menu.
- **Cmd+Shift+I** opens the model menu.
- **Cmd+Shift+E** opens the effort menu.

Once a menu is open, the number keys **1** to **9** select an item in it. Mei therefore presses Cmd+Shift+M and then the number for the mode she wants. On Windows and Linux, Ctrl takes the place of Cmd in all three shortcuts.